**Is ChatAndBuild pitched at people who know a field but aren't developers, say a therapist or a personal trainer?**

Yes. In Anthropic's case study, ChatAndBuild CEO Christel Buchanan said the company had "made entrepreneurship accessible to anyone with domain expertise." Her examples were a therapist creating and monetizing therapeutic AI agents, a fitness trainer building personalized workout applications, and a financial analyst creating DeFi strategy agents. She credited Claude with the shift, saying: "Claude transformed us from a development platform into an entrepreneurship enablement engine." ChatAndBuild is a no-code platform on which users build AI applications through natural language.